`ZoomMtg.init()` in the Client View (full-page interface) of the Zoom Meeting SDK for Web has five boolean display options. `showMeetingHeader` shows the meeting number and topic and defaults to true. `disableInvite` hides the invite button, `disableRecord` hides the record button, `disableJoinAudio` hides the join audio option, and `disablePreview` skips the A/V preview; these four default to false. A separate view option, `defaultView`, takes `'gallery'`, `'speaker'` or `'multiSpeaker'`.

```javascript
ZoomMtg.init({
  leaveUrl: 'https://yoursite.com/meeting-ended',
  showMeetingHeader: true,
  disablePreview: true,
  defaultView: 'gallery',
});
```